**"Untrusted" covers every result in an async tool agent**

Untrusted tool output, in a Claude Platform agent with async tools, means all of it. The category includes a call's first result, its late result (one that arrives later in the conversation), and the output of every other tool while a call is running. Placement matters as well: deliver tool output inside `tool_result` blocks, and keep it out of `system` prompts and plain user `text` blocks. These habits lower prompt injection risk without eliminating it, so risky steps still need checks in application code.